**Identifying the task behind an attempt in the Claude Cookbooks latency data**

Every line in the Claude Cookbooks latency optimization files `sweep.jsonl` and `baseline.jsonl` is one task attempt, so it has to say which task was attempted. The group of tasks redrawn together is recorded too, and for independent tasks that group is identified by the task's own id. The group goes in the field `cluster`, while the task's id, job and level go in `task`, `type` and `level` respectively.